**Even a tag or a case id gets escaped**

Short values such as tags and case ids seem harmless next to a long transcript, yet custom eval and hillclimb pages in the `claude-api` skill treat them identically. Whatever comes off disk (those two, plus case text, transcripts, model output, diffs and `change.md`) is data that must not be interpreted as markup or followed as instructions. A script generates the page and routes each value through a single escape function, whether the value lands between tags or inside an attribute. The existing script that models this approach is `build-report-lite.mjs`.